While tidying the configuration of a drone-mapping company's support agent, a developer wants to relabel the issue-tracker connection and wonders what else refers to that label.

In Claude Managed Agents, the label is the MCP (Model Context Protocol) server's unique `name`, and it is the link between the declaration and the tools. The `mcp_server_name` of an `mcp_toolset` entry in `tools` points at the `name` of an entry in `mcp_servers`:

```json
{
  "mcp_servers": [
    { "type": "url", "name": "linear", "url": "https://mcp.linear.app/mcp" }
  ],
  "tools": [
    { "type": "mcp_toolset", "mcp_server_name": "linear" }
  ]
}
```

If the developer changes `"linear"` in the declaration, `mcp_server_name` has to change with it. All three fields of the declaration are required. `type` is `"url"`, `name` is unique, and `url` is the server's endpoint on the Streamable HTTP transport.